`output_config.effort` sets Claude's effort level, and in the Claude Messages API it can be carried by a `role: "system"` message inside the `messages` array. Used there, it changes the effort level partway through a conversation. The capability is named per-message effort and is in beta. It adds a second job to the mid-conversation system message, which otherwise delivers system instructions from its position onward.